Priya runs support for a small shop, and the MCP (Model Context Protocol) server for her internal order-lookup tool accepts one shared API key. It has no sign-in flow, and she wants Claude to reach it without anyone pasting the key into chats.

She can add the server to Claude as a custom connector with a request header, a fixed credential that Claude stores and sends on every request to the server. Request headers are available on Free, Pro, Max, Ultra, Team, and Enterprise plans. Where the **Add custom connector** dialog shows **Request headers**, she does this:

1. Open **Request headers**.
2. Choose the header name.
3. Enter the value exactly as the server expects it.
4. Mark the header **Required** or leave it optional.
5. Click **Add**.

On Team and Enterprise plans, everyone in the organization uses that credential, so OAuth fits better when each person needs their own account.